**Giving an agent a private server: model coverage and headers**

For an agent session that needs tools from a Model Context Protocol server on a private network, two practical questions are which models qualify and whether an `mcp-client-*` beta header is listed as required. Every model qualifies, at research preview status. The headers (`mcp-client-2025-11-20`, `mcp-client-2026-09-15`, `mcp-client-2026-11-21`) are listed for the Messages API alone. Both answers describe MCP tunnels on Claude Platform as used from Claude Managed Agents.